The Messages API and Managed Agents put the sign of a streaming refusal, a Claude response stopped by a safety classifier, in different places. A Messages API stream ends with `stop_reason` `"refusal"`, and `stop_details` arrives on the `message_delta` event. Managed Agents, in beta on the Claude API and Claude Platform on AWS, reports on the `session.status_idle` event, where `"refusal"` can be in `stop_reason.type` or in `stop_details.type`. Both of those fields need checking, since the first can read `"end_turn"` and `stop_details` can be `null`.